**First time wiring up a non-human identity here. What gcloud command gives my app's service account permission to use Claude Models on Google Cloud (Anthropic managed)?**

Add an IAM policy binding on the project that grants the service account `roles/claude.user` (Claude User):

```bash
gcloud projects add-iam-policy-binding my-project-id \
  --member="serviceAccount:my-app@my-project-id.iam.gserviceaccount.com" \
  --role="roles/claude.user"
```

Put your project ID in place of `my-project-id`, and your service account's address after the `serviceAccount:` prefix. The Claude User role is the right one for calling Claude Models on Google Cloud (Anthropic managed) because it includes sending messages and counting tokens, while the read-only `roles/claude.viewer` role doesn't. A new grant can take a moment to apply.